**The result message as a signal to send again**

A result message marks the end of a response from Claude in a Claude Agent SDK session. With streaming input, the mode that keeps a session open for several messages, it tells the application when to send the next one. An application that waits for the previous response's result message before sending gets a separate response from Claude for each message. The rule applies in both TypeScript and Python.